For querying, exploring or analyzing existing data in a Pigment workspace, the Pigment plugin in the Claude marketplace describes one skill as the one to always use. Ambiguity handling, analysis patterns, data concepts, query formulation and the analysis workflow all fall within its coverage. The skill's identifier is `analyzing-pigment-data`.